A market research agent should open only pages that its search turned up, ignoring links users paste and links found within fetched pages.

In the Claude Messages API, the web fetch tool's `url_sources` parameter selects which parts of the conversation may supply fetchable URLs. The `user_input` key accepts only `"all"` or `"none"` as its `type`. The keys `client_tool_results` and `server_tool_results` accept those two plus an `"only"` or `"except"` filter that names tools. A filter on `server_tool_results` names `web_search` or `web_fetch`.

```json
{
  "tools": [
    { "type": "web_search_20250305", "name": "web_search" },
    {
      "type": "web_fetch_20260318",
      "name": "web_fetch",
      "url_sources": {
        "user_input": { "type": "none" },
        "client_tool_results": { "type": "none" },
        "server_tool_results": {
          "type": "only",
          "tools": [{ "type": "tool_reference", "name": "web_search" }]
        }
      }
    }
  ]
}
```

This configuration leaves web search results as the sole source. `url_sources` also works with `web_fetch_20250910`, `web_fetch_20260209` and `web_fetch_20260309`.